# Four ways the road trip planner's live reply can go wrong, compared

Anthropic's road trip planner quickstart (`managed-agents/roadtrip-planner` in `anthropics/claude-quickstarts`) renders a Claude Managed Agents session as it happens. It passes `event_deltas[]=...` on `GET /v1/sessions/{id}/events/stream`, a server-sent events (SSE) stream, so that previews carry the reply token by token. The quickstart's debugging guide lists four failures that all get in the way of a live reply and have different causes.

| What you see | Where the fault lies | Fix |
|---|---|---|
| `tsc` rejects `event_deltas`, `injection_location`, or the `lib/sessions/accumulate` import | The installed SDK | Upgrade `@anthropic-ai/sdk` |
| Replies arrive whole | The org's streaming gate, or the SDK | Confirm enrollment in the update and upgrade `@anthropic-ai/sdk` |
| Events come only in end-of-turn bursts | A proxy | Use `next dev` directly on localhost first |
| The turn ends with no reply after `model_overloaded_error` | The API | Resend, or pick another model for the next trip |

The type errors appear when the installed SDK predates the 2026-07-01 Managed Agents update.

Whole replies have two possible causes. When the org's streaming gate is closed, `event_deltas` is silently ignored. Alternatively, an older SDK's stream parser drops the `event_start` / `event_delta` events because it does not recognize them.

Bursts point elsewhere: a proxy is buffering the SSE response, so events are held back until the end of the turn.

The last case does report itself. The app's rail shows a `session.error` of `model_overloaded_error`, meaning that the API was overloaded and the session's retries ran out.